**Sample files in the Excel demo agent**

`budget_tracker_template.py`, `Budget_Tracker.csv` and `Income_Tracker.csv` are three files in the `excel-demo/agent` folder of anthropics/claude-agent-sdk-demos. `budget_tracker_template.py` is a Python template for budget tracking. `Budget_Tracker.csv` contains sample budget data, and `Income_Tracker.csv` contains sample income data. They sit next to the `.venv/` virtual environment and the xlsx skill's files in `.claude/skills/xlsx/`.